**Q: I used to lose output in Claude Desktop's Code terminal all the time. Either the shell died and the tab vanished, or I closed one mid-command. Any better now?**

Claude Desktop v1.49585.0 (2026-09-08) addressed both cases in Code terminal tabs. A tab now shows when a command is still running, and the app asks before closing a tab in that state. When a tab's shell crashes or is killed, the tab stays open and offers a Restart option. Before that release, such a tab closed silently and took its output with it. On v1.49585.0 or later, you can read what the shell printed and then restart it.